**Two things bug me about Claude Code artifacts: Claude answers comments without my asking, and it touches my local file when publishing. One setting for both?**

They are separate environment variables with separate version requirements. `CLAUDE_CODE_ARTIFACT_COMMENTS_AUTOREACT=0` stops Claude from replying on its own to comments sent to it, and it needs Claude Code v2.1.228 or later. `CLAUDE_CODE_ARTIFACT_PUBLISH_EDITS=0` stops Claude from applying small changes to the artifact's local file as part of publishing it, and it needs v2.1.300 or later. A version between those two supports only the first. To apply both on every launch, add them to `~/.claude/settings.json`:

```json
{
  "env": {
    "CLAUDE_CODE_ARTIFACT_COMMENTS_AUTOREACT": "0",
    "CLAUDE_CODE_ARTIFACT_PUBLISH_EDITS": "0"
  }
}
```